**Q: Doesn't the transitions endpoint on a Jira issue list every move in the workflow? I want to close a ticket and leave a note in one request.**

It lists fewer than that. A transition moves an issue between statuses, and `GET /rest/api/3/issue/{keyOrId}/transitions` in the Jira Cloud REST API returns only those valid from the issue's current status. Add `expand=transitions.fields` to see which fields each one requires.

To perform a transition, `POST` to the same path. The example body in the jira-api skill of Anthropic's claude-tag-plugins repository picks a transition by ID, sets a resolution and adds a comment, where `<ADF>` is the comment in Atlassian Document Format:

```
{"transition":{"id":"31"},"fields":{"resolution":{"name":"Done"}},"update":{"comment":[{"add":{"body":<ADF>}}]}}
```

Success returns `204`.